Message Batches API requests on the Claude API are Messages API requests processed asynchronously, and most features work the same way there, including vision, tools and caching. A short list does not carry over. A batch request can't set `stream`, `speed`, `fallbacks` or `max_tokens: 0`. It also can't use async tools, which means the wait tool or `status` on a `tool_result`.